Mechanism, as an adoption gate in an eval-driven cost-reduction search for a Claude-powered app, checks that a change saves money in the way it was predicted to. Each candidate comes with a stated prediction of how the saving arises, and the measurements must show it. For the prediction "this edit removes duplicate lookups", the evidence is fewer tool calls. A lower bill alone does not satisfy this gate, which applies together with the quality-band and cost-margin gates.